**Group policy vs. org-wide Claude Code hooks in the Enterprise Admin Console: override or merge? And can I exempt one group?**

Hooks in a group's policy add to the organization-wide hooks, so members of that group get both sets. To exempt a group, set `disableAllHooks` to `true` in its policy, under **Organization settings > People > Permission policies**, in the policy's **Claude Code** section. That turns off your console hooks and your console status line for the group. It reaches further than some admins expect, because it also turns off those developers' own hooks and status lines. It leaves the computer's managed settings alone: hooks and a status line defined there still run.